Before a team demo, a platform engineer wants the agent in the long-horizon coding agent demo (archived repository `anthropics/riv2025-long-horizon-coding-agent-demo`) to be able to record its errors somewhere he can read them.

The CDK-generated `AgentCoreCloudWatchPolicy` allows only `cloudwatch:PutMetricData`, so log writes fail silently. `LEARNINGS.md` fixes this by adding an inline policy to the AgentCore execution role, for example `claude-code-agentcore-role`:

```json
{
  "Version": "2012-10-17",
  "Statement": [{
    "Effect": "Allow",
    "Action": [
      "logs:CreateLogGroup",
      "logs:CreateLogStream",
      "logs:PutLogEvents",
      "logs:DescribeLogGroups",
      "logs:DescribeLogStreams"
    ],
    "Resource": "arn:aws:logs:<REGION>:<ACCOUNT_ID>:log-group:/aws/bedrock-agentcore/*:*"
  }]
}
```

He replaces `<REGION>` with the target AWS region and `<ACCOUNT_ID>` with the account number. The file also marks a root fix as still needed: adding `logs:*` to `AgentCoreCloudWatchPolicy` in the CDK stack.